Three scope strings appear for most webinar API endpoints in the Zoom plugin's granular-scopes reference (`granular-scopes.md` in Anthropic's knowledge-work-plugins repository), though a few endpoints have fewer. One carries no suffix, another adds `:admin` and the last adds `:master`, as in `webinar:read:registrant`, `webinar:read:registrant:admin` and `webinar:read:registrant:master`. Ahead of the suffix come the `webinar` prefix, one of four action words (read, write, update, delete) and the resource being acted on. That gives the general shape `webinar:<action>:<resource>`.